**Several assistants in one editor**

Rosa is a backend engineer who likes to compare coding tools, and her VS Code setup holds several AI extensions. She adds Claude Code, but its icon doesn't show up at the top right of the editor or in the Activity Bar. She has a file open, the folder is trusted, and VS Code is newer than 1.94.0.

The remaining check for a missing Claude icon in the Claude Code VS Code extension is a conflict with another extension. Rosa tests for one by temporarily turning off her other AI extensions and looking for the Claude icon again.

Turning them off is a temporary diagnostic step. While she investigates, she can also open the Claude Code chat panel from the Status Bar or the Command Palette.